After fixing a hang at sign-in, a team lead on a conference-room product finds that the app now stalls one step later, while entering the call. She wants every place that needs the same fix.

The Windows message loop guide in the partner-built Zoom plugin (Anthropic's knowledge-work-plugins repository) says a Zoom Windows SDK app must process Windows messages, which carry the SDK's callbacks, while waiting after `SDKAuth`, while waiting after `Join` for the status to become in-meeting, and continuously in the main application loop. In the snippets below, `ProcessMessages()` stands for that message handling.

```cpp
authService->SDKAuth(authContext);
while (!authenticated) {
    ProcessMessages();
}
```

```cpp
meetingService->Join(joinParam);
while (meetingStatus != IN_MEETING) {
    ProcessMessages();
}
```

```cpp
while (!exit) {
    ProcessMessages();
}
```

Her stall fits the second case. The same rule also covers a wait for any other SDK callback.